Fixed fields are the group of request settings that stay constant across a Claude API message thread (beta). The group consists of `model`, `tool_choice`, `thinking`, `mcp_servers` (apart from each server's authorization token), `context_management`, `output_config`, the `skills` in `container`, the top-level `cache_control`, and the set of betas in the `anthropic-beta` header. Send them on every request of the thread, using the values that the create request used.